**Telling whether a plugin's served version really moved**

An update to a Claude plugin's served version doesn't always change which version is served, so code reading the Compliance API feed should compare the before and after IDs. Equal IDs mean the served version was kept, and different IDs mean it moved. A missing before ID shows that the plugin was not serving any version until then. On the `claude_plugin_served_version_updated` activity from `GET /v1/compliance/activities`, the earlier version is `from_plugin_version_id` and the resulting one is `to_plugin_version_id`.